"Keep going" prompts are messages a client should not send during an outcome in Claude Managed Agents (beta). An outcome is a goal with a rubric, defined by `user.define_outcome`, and the harness runs an iterate, grade and revise loop on it. The agent already knows to continue until a terminal result (`satisfied`, `max_iterations_reached`, `failed` or `interrupted`) arrives. A `needs_revision` result leads the agent into its next iteration without any message from the client.